Enterprise Frontier Safeguards, abbreviated EFS, supports customer-owned storage, in which a workspace uses the organization's own Amazon S3 or Google Cloud Storage bucket. The feature is in beta. An organization uses it under its agreement with Anthropic, and examples of such an agreement include the Internal use only terms, the Commercial Terms of Service, and the Service Specific Terms.